**How many of my messages are still waiting after a result?**

When an app on the TypeScript Agent SDK has sent Claude Code several messages, some of them may not have been handled yet when a result arrives. The result itself states the size of that backlog, measured when Claude Code produced it, and counts the messages that were sent with `origin: { kind: "human" }`. Look for the number in `queued_turn_count`, an optional field of `SDKResultMessage`.